Delegation, as defined in Claude Academy's AI Fluency for K-12 Educators course, means deciding what is worth handing to AI in the first place. The decision is made upfront and covers the right task, the right tool and the right data to bring to AI, along with what stays with the educator. A teacher who sorts out which parts of their data work are safe for AI and which must remain in their own hands is practicing Delegation. It is the opening half of the Delegation-Diligence loop.